Lena is writing a small internal wrapper function for her university lab's tooling. It should turn off a federation rule for a given workspace, and she is deciding what arguments the function must take.

For the Claude API's Remove Federation Rule Workspace endpoint, two strings are needed, and both go in the URL path. `federation_rule_id` is the ID of the federation rule, and `workspace_id` is the ID of the workspace for which the rule gets disabled:

```
DELETE /v1/organizations/federation_rules/{federation_rule_id}/workspaces/{workspace_id}
```

The endpoint also accepts an optional `anthropic-version` header, a string such as `2026-10-21`, so her function can treat the version as an optional argument. Authentication is separate from these parameters: the caller supplies an OAuth access token with the `org:admin` scope, and Admin API keys are not accepted.